Marcus manages Windows laptops for a logistics company, and his reminder emails have not stopped staff from pointing Claude Desktop on third-party (3P) at server folders. He worries about folders kept offline by Windows Offline Files, where an agent's rename or save command can delete a file locally and on the server.

The managed configuration setting `allowedWorkspaceFolders` enforces his rule. Users may attach only folders inside a listed root, so listing only local folders keeps them from attaching any network folder. On his laptops the home directory is on `C:`, so this value works:

```json
["~/ClaudeWork"]
```

A leading `~` expands to each user's home directory. He should list working folders rather than the home folder itself. The allowlist doesn't limit local MCP servers, and on Windows it does not confine a Code session's shell commands.